The quickstart form of `$client->beta->sessions->create()`, which starts a Claude Managed Agents session in PHP SDK 1.0.0+, uses four named arguments. `agent:` identifies an existing agent, `environmentID:` is set to `$environment->id`, `asyncTools:` is set to `['type' => 'enabled']`, and `title:` is a string. The method returns a session object, and `$session->id` is its ID.

```php
$session = $client->beta->sessions->create(
    agent: ['type' => 'agent', 'id' => $agent->id, 'version' => $agent->version],
    environmentID: $environment->id,
    asyncTools: ['type' => 'enabled'],
    title: 'Quickstart session',
);
echo "Session ID: {$session->id}\n";
```